# Worked example: four requests against one skill's versions

Suppose a developer maintains a skill through the Claude API and wants to add a version, review the versions that exist, inspect one of them and then remove it. Each step maps to one endpoint. In the request lines below, `{skill_id}` stands for the skill's identifier and `{version}` stands for a particular version of that skill. Both are path parameters that are filled into the URL.

**Step 1: add a version.** The developer calls Create Skill Version, a POST request that makes a new version of the skill.

```
POST /v1/skills/{skill_id}/versions
```

**Step 2: review what exists.** Keeping the URL and switching the method to GET gives List Skill Versions, which lists the versions belonging to that skill.

```
GET /v1/skills/{skill_id}/versions
```

**Step 3: inspect one version.** The method stays GET, but the path gains a final segment. This is Get Skill Version, and it retrieves the one version picked out by `skill_id` and `version` together.

```
GET /v1/skills/{skill_id}/versions/{version}
```

**Step 4: remove that version.** The URL from step 3 is reused with the DELETE method. Delete Skill Version deletes the one version that the same two parameters identify.

```
DELETE /v1/skills/{skill_id}/versions/{version}
```

Across the sequence, exactly one thing changes at each step. Moving from create to list changes the method from POST to GET, moving from list to get appends `/{version}` to the path, and moving from get to delete changes the method from GET to DELETE.